**Q: My understanding is that the AI Lawyer plugin for Claude only reads my legal documents and can't change or remove anything. Is that right?**

No, the plugin is not read-only. According to its Claude marketplace listing, AI Lawyer can "Read, create, update and permanently delete authorized documents, conversations and cases; draft, revise and export agreements." Two words in that sentence deserve attention. Deletion is described as permanent, and all four operations (reading, creating, updating and deleting) apply to documents, conversations and cases that are authorized. For agreements, the listing names three further actions: the AI Lawyer plugin can draft them, revise them and export them.